Following an internal setup guide for a library consortium's catalog-cleanup agent, a developer gets stuck on the line about storing an Anthropic-issued key for the server. The guide was written for the Claude API, but this deployment goes through Claude Platform on AWS.

The guide describes the wrong authentication path. In Claude Managed Agents (beta on both platforms), a self-hosted worker is the process that polls for work and executes tools, and how it authenticates depends on where Managed Agents is used. The environment service key, `ANTHROPIC_ENVIRONMENT_KEY`, normally authorizes polling the work queue and submitting results. Through a cloud platform, the worker presents that platform's credentials in its place.

The thing to protect therefore changes. The developer revises the guide so that tool calls run somewhere with no access to the worker's cloud credentials or to the cloud metadata server.